**Two calls for a server-stored Claude chat in PHP or Ruby**

Having the Claude API hold a chat's history for a short time, through message threads (beta), takes one call to build a helper and one call per turn. The helper adds the beta header and keeps the conversation in memory only. From release 1.2.0, PHP passes an array to `send`; from release 2.2.0, Ruby passes braces to `send_message`.

```php
$thread = $client->beta->messages->thread(...);
$thread->send([...]);
```

```ruby
thread = client.beta.messages.thread(...)
thread.send_message({...})
```